**I assumed the valuation step of initiating-coverage spits out its own spreadsheet alongside the model. Correct?**

No. Task 3 of the initiating-coverage skill in anthropics/financial-services tells Claude: "Do NOT create a separate Excel file." The valuation tabs go into the financial model already built in Task 2, `[Company]_Financial_Model_[Date].xlsx`, which keeps all quantitative data in one place. The tabs to add are a DCF (discounted cash flow) tab with full calculations, a sensitivity analysis tab, a comps tab with peer data, a precedent transactions tab if applicable, and a valuation summary tab. The written analysis is a separate Markdown file, `[Company]_Valuation_Analysis_[Date].md`.